**Example service account from List Service Accounts**

The example response for the Claude API's List Service Accounts endpoint (`GET /v1/organizations/service_accounts`) shows one service account. Its `id` begins with `svac_`, its `type` is `"service_account"`, its `name` is `"ci-deploy-bot"` and its `organization_role` is `"admin"`. The excerpt below omits the object's other fields. The endpoint requires an OAuth access token with the `org:admin` scope and does not accept Admin API keys.

```json
{
  "id": "svac_01SDCCSbTxrXDpWc1phhtcfK",
  "name": "ci-deploy-bot",
  "organization_role": "admin",
  "type": "service_account"
}
```